The Enterprise Admin Console rollout for Claude Code (terminal and VS Code, Claude Desktop 3P organizations) follows a fixed order after the requirements are checked:

1. Review the settings already saved.
2. Prepare the connection to the provider or gateway.
3. Move any Claude Code managed settings into the console.
4. Turn on sign-in from Claude Code, for a pilot group first if possible.
5. Remove managed settings from pilot computers, or keep them beside the console.
6. Send pilot developers sign-in instructions the same day.
7. Check that settings apply, then turn on sign-in for everyone else, repeat step 5 on their computers, and send instructions.